**Removed user shared a project org-wide in Claude. Where is it now?**

Look under the "Team" tab. In a Claude Team or Enterprise organization, a project that a member shared with the entire organization appears there after that member is removed.

Remaining members can view or edit the project from that tab, and which of the two they can do depends on their permissions. If you don't find it under "Team", the visibility may have been narrower: a project shared with specific users only appears under "Shared with me" for those users, and a private project is not accessible to other members.